Setup is done, and Hugo, an operations coordinator, is staring at the chat bar. His instinct is to test Claude with a quick trivia question, but he suspects that won't show him what the tool is for.

A better first task for Claude Cowork comes from his actual to-do list. Good candidates have at least one of three traits: the work is spread across his tools, it takes several steps, or it needs real work on his computer. For that last kind, where local files are involved, he uses the Claude desktop app. Hugo starts a new task, sets the working folder by selecting Work in a folder in the chat bar, and describes the result he needs. Cowork then does the work over many steps and saves the output there.